**Where does the mail password go on a self-hosted Managed Agents server?**

The password that a self-hosted Claude Managed Agents server uses to sign in to its mail server belongs in an environment variable named `CMA_MAIL__PASSWORD`, with two underscores before `PASSWORD`. An operator who fills in `mail.username` and skips that variable gets `mail.username is set and the mail password is not` in the server log. Setting the variable fixes the error, and removing `mail.username` is the alternative. The server needs a restart after the change.